To build a Shopify store, manage one that is already running, or analyze a store's performance from within Claude, a merchant can use a plugin in the Claude marketplace that is listed for those three jobs. That plugin is named Shopify, and its listing is found at claude.com/marketplace/plugins/shopify, where it is offered with an "Add to Claude" button.